A Claude Academy example of literature review mapping follows a grad student who had read twenty papers on AI in K-12 and lost the thread. Claude drew five argument clusters: AI literacy, AI-powered pedagogy, Student agency, Assessment & analytics, and Critical & equity. Tension lines, which mark disagreements between camps, connected them. The expanded panel for AI-powered pedagogy listed its core claim, key voices, what they agree on, and blind spots.